**Controlling when Claude Code asks first**

How often Claude checks with you before changing a file or executing a command in the Claude Desktop Code tab depends on one choice, the session's permission mode. To change it, open the **+** menu of the prompt box and choose **Permission mode**, or use the mode selector under the prompt box if that is what appears. A mode that is missing from the list may have been blocked, since enterprise administrators are able to limit the choices.